A deployment pipeline for a parcel-tracking chatbot fills in request headers from variables. After a rename, one variable is no longer substituted, and the literal text `WORKSPACE_ID_HERE` goes out with each call to Claude. All of them fail.

The Claude API checks the value of the `anthropic-workspace-id` header, which names the workspace a request runs in. When that value isn't a valid workspace ID, the response is a 400 `invalid_request_error` with this message:

```
anthropic-workspace-id header must be a valid workspace ID.
```

A workspace ID looks like `wrkspc_01AbCdEfGhJkLmNpQrStUvWx`. The correct one can be copied from the **ID** column of the Workspaces page in the Claude Console (`platform.claude.com/settings/workspaces`). This error differs from the 404 `not_found_error`, which the API returns when the header names a workspace outside the Developer API key's reach.